**Is `value` in the workspace rate limits data source always a number somebody set specifically on the workspace?**

No. In `items.limits` of the `anthropic_workspace_rate_limits` data source, part of the Anthropic Terraform provider, `value` is a Number giving the workspace's value for one limiter type, such as `requests_per_minute`. Where the number originates depends on the neighboring `source` attribute. When `source.type` is `workspace`, `value` is the workspace-level override. Otherwise it is the organization's value.

Organization values appear only when the optional argument `include_inherited` is `true`. With that argument left out, the list is limited to limiter types that have a workspace-level override.